A hand edit to a code-generated file in Anthropic's Ruby SDK survives the next run of the generator, because fresh output is combined with custom changes through a git merge and does not replace them. When both touch the same code, the result is an ordinary merge conflict. For this reason the CLAUDE.md file of anthropic-sdk-ruby calls generated files safe to edit and asks contributors to make a fix in the place where the code lives.